A support glossary for a patent-search assistant has a single entry, "monthly limit," and agents keep sending law firms to the wrong setting.

Linked billing, the beta Claude Platform feature in which a customer's Claude organization pays for an app's usage, involves three settings that need separate entries:

* **The app's spend cap:** the amount in US dollars that one app can bill the customer each month. The approval page labels it a monthly spend limit, which causes the mix-up.
* **The organization's Monthly spend limit:** it limits all of the organization's usage and is set under Spend limits at https://platform.claude.com/spending/spend-limits.
* **The customer's default cap:** it applies in full to each linked app that has no cap of its own.

The glossary should also note that an app's cap can be higher than the organization's limit.